Switching inline agent definitions on or off for a Claude Managed Agents agent is done with an empty block in Anthropic's Terraform provider (public beta). The choice is carried by the block's name, `enabled` or `disabled`, and there is nothing to fill in. Those two optional, fieldless attributes make up `inline_agents`, which the `anthropic_beta_agent` resource provides under both `subagents.enabled` and `workflows.enabled` of `multiagent.multiagent_20261001`.

```terraform
inline_agents = { enabled = {} }
```

```terraform
inline_agents = { disabled = {} }
```